qpdf is the command-line tool that the PDF skill's REFERENCE.md names for repairing corrupted PDFs. That file is the advanced PDF processing reference in the research-agent demo of the anthropics/claude-agent-sdk-demos repository. Under its troubleshooting heading it shows two qpdf commands against the damaged file, with `--check` coming first and `--replace-input` second.

```bash
# Use qpdf to repair
qpdf --check corrupted.pdf
qpdf --replace-input corrupted.pdf
```